**Approving the first message to another Claude Code project**

Before your first message to another of your Claude Code projects (public beta) goes out, Claude displays its text and waits for a decision. To hold the message back, pick **Deny**. To send just this one, pick **Allow once**. To send it and also let both projects message each other going forward, pick **Always allow**. Messages between projects work on Pro, Max, and Ultra plans, and Team and Enterprise plans require an Owner to enable the **Messages between projects** setting.